**Q: Added an MCP server to my Claude Code plugin. How do I check it loaded?**

Load the plugin, then run `/mcp` in the session and look for your server. If the session was already running when you added it, run `/reload-plugins` first, or start a new session.

Don't search for the bare server name alone, because a plugin's server is listed with a prefix in the form `plugin:<plugin>:<server>`. A server you named `db` in the `.mcp.json` of a plugin called `my-plugin` appears as:

```text
plugin:my-plugin:db
```

Seeing that entry in `/mcp` confirms that Claude Code picked up the server from your plugin.